**Q: I'm building an eval to compare Claude models on extracting fields from project reports. IDs are easy to check with an exact match, but one field is a full sentence describing the top risk. How do I grade that?**

Send that field to an LLM judge, a second model that checks an answer and decides whether it's right. Code can't tell whether two differently worded sentences name the same risk, so an exact match would fail correct answers. Claude Academy's example eval for Meridian, a fictional engineering consultancy, splits the work this way: code checks `project_id` and `schedule_status`, and the judge grades the sentence in `top_risk`. One exception applies. When a report names no risk, the expected `top_risk` is `null`, and code can check that with an exact match.